**If Anthropic trusts my OIDC provider, can any token it signs call Claude as my service account?**

No. Registering the provider as a federation issuer (`fdis_...`) is one piece of Workload Identity Federation (WIF) on Claude Platform. The link to a service account (`svac_...`), the non-human identity that a federated token acts as, is a separate resource called a federation rule (`fdrl_...`).

A rule names one issuer, a set of `match` conditions and a `target`. A JWT can mint a token through that rule only when it comes from the rule's issuer and satisfies the `match` conditions. The minted token then acts as whatever the rule lists as its `target`, such as a service account named `inference-worker`.